A new AI model launches with impressive public scores, and Chloé, a pharmacology researcher, wonders whether it will actually handle her dose-response analyses any better. Last time she spent a week poking at a new model and still had no clear verdict.

Claude Academy's AI Fluency for Scientists (beta) addresses this in its section "Set benchmarks for the progress that matters to you." The course notes that new models come out often and that their public scores say little about your own work. It has learners build a personal benchmark of five tasks, a repeatable way to measure whether AI is improving at the tasks they care about, and decide in advance what they will do when it is. With hers in place, Chloé can tell in minutes whether a new model is better at her work.